**I've been reading up on Metal for Claude because I spend half my week hunting for files and working out who knows whom. Am I right that it has tools for both documents and people?**

Yes. The Metal listing in the Claude marketplace includes both. For documents, it provides `get_document` and `search_documents`.

People, users and teams are covered by six tools, two for each. The people tools are `search_people` and `get_person`, the user tools are `search_users` and `get_user`, and the team tools are `list_teams` and `get_team`. Teams are the exception in the naming pattern, since they have a list tool where people and users have a search tool.

Metal's description also names inspecting source documents and mapping contacts among its uses, and says it respects each user's Metal permissions.